One page answers both of these Claude API questions: how does appending a system message during a conversation affect the prompt cache, and which beta header is needed for a system message scoped to a turn? It is `https://platform.claude.com/docs/en/build-with-claude/mid-conversation-system-messages.md`, the page for mid-conversation system messages, which also names the models that accept them. The scoped kind are known as turn-scoped messages, and the header they use is their own.